Switching a US-pinned Claude Managed Agents agent to another model id while keeping its geography requires sending the pin again in the same request. Omitting it removes the pin, because the update swaps out the entire `model` object rather than merging fields. The Python SDK call (0.121.0 or later) is `client.beta.agents.update`; here `agent_id` is the agent's id and `MODEL` is the model id to use:

```python
import anthropic

client = anthropic.Anthropic()
agent = client.beta.agents.update(
    agent_id,
    model={"id": MODEL, "inference_geo": "us"},  # restate the pin
    betas=["managed-agents-2026-04-01"],
)
```